An accountant named Dolores notices that her laptop crawls whenever she asks Claude to work through a folder of files, while a colleague's newer machine handles the same job comfortably. Her laptop has 8 GB of memory, and both of them use Claude Desktop on third-party (3P), the standard app with a managed configuration for third-party inference.

Memory is a likely cause. For tasks, in which Claude works with files and tools on the device, Claude Desktop runs a virtual machine locally, and that virtual machine uses up to 4 GB while it runs. On a device with 8 GB or less, the virtual machine can start, but tasks can run slowly. The requirement is the same on macOS, Windows and Linux (beta): 8 GB minimum, 16 GB recommended. Dolores meets the minimum, and a 16 GB device would meet the recommendation.